**Getting Config changes onto members' machines**

*Q: I've managed desktop software for years, so I'm used to deploying every policy change. After I save something on the Config page in Claude for Government, what do I push to endpoints, and does everyone need to restart?*

You don't push anything. Config is the web portal page that sets product behavior for the people you manage, and Claude Desktop picks up its changes by itself. The app checks for changes at launch and also while it runs.

As for restarts, Claude Desktop asks members to restart when a change needs it. So after you turn on web search, adjust Product availability, or lock a banner from the tenant view, you save the change and have no deployment step to run.